**Turning Arbitrum collection back on in TRES Finance**

A user who wants TRES Finance to collect a disabled Arbitrum platform again needs this mutation from the TRES MCP GraphQL API:

```graphql
setPlatformCollectionStatus(platformCollectionStatuses: [{platform: ARBITRUM, enabled: true}])
```

Three steps must precede it when Claude carries out the request. Claude is told to confirm through `admin { disabledPlatforms }` that ARBITRUM is listed, display the change as "ARBITRUM: Disabled → Enabled", and obtain the user's approval. This sequence is the "Enable Arbitrum" workflow of tres-settings-management, a skill in the TRES Finance plugin for Claude Code.